Claude Code's diff panel, opened with `/diff` in fullscreen rendering (v2.1.287 or later), is navigated with the mouse and a few keys. Click a file's row in the list to jump to that file, and scroll the panel with the mouse wheel. A file list too long to fit scrolls with `Alt+Up` and `Alt+Down`, or `Ctrl+Up` and `Ctrl+Down`. The list skips test files and generated files, and it collapses changes from before this session into one line at the bottom. Click either count line to expand it.